**Q: I'd love for Claude's answer to show up in my console bit by bit instead of all at the end. How would my C# MCP chatbot do that?**

Call `GetStreamingResponseAsync` and write each piece to the console inside an `await foreach` loop. This is how the C# Model Context Protocol (MCP) client tutorial sends every user query to Claude:

```csharp
await foreach (var message in anthropicClient.GetStreamingResponseAsync(query, options))
{
    Console.Write(message);
}
Console.WriteLine();
```

`anthropicClient` is the Microsoft.Extensions.AI `IChatClient` created from an `AnthropicClient` with `.AsIChatClient("claude-haiku-5-5")`. `query` is the line that the user typed, and `options` is a `ChatOptions` object carrying `MaxOutputTokens = 10000` and the MCP server's tools. The final `Console.WriteLine()` ends the line once the streamed reply is finished.